**`budget_tokens` and effort**

In extended thinking, the deprecated fixed-budget setting on the Claude API, `budget_tokens` is what determines how deeply Claude thinks. When an effort change leaves the thinking as it was, the budget is the value to adjust. Claude Opus 4.5 (`claude-opus-4-5-20251101`) uses both controls: effort there shapes the whole response, and it works together with the budget.